`inferenceBedrockSsoRoleName` is the key to vary when groups of users need different Amazon Bedrock permissions under in-app AWS sign-in in Claude Desktop on 3P. A single managed configuration supports one AWS account and one role, so everyone who receives it signs in to the same account and assumes the same permission set. An administrator separates groups by deploying distinct configuration profiles, each with its own value for this key.